# Runbook review: handling blocked attestations

A teammate drafted an internal runbook for the Security posture page in claude.ai, where members save attestations on controls. It covers saves that the page refuses because of an attestation's comment. These are the review comments.

> "The message 'This attestation may have a comment that couldn't be loaded.' marks the attestation with the broken comment."

Incorrect. That message appears on every attestation, including those with no comment. When one stored comment cannot be loaded, the page does not indicate which one it is.

> "Escalate to an Owner, who will not see the message."

Remove this. The loading message does not depend on role, so an Owner might get it. Another member might load the page cleanly if the failure affected only you. If a stored comment is at fault, everyone gets the message, because the page loads all of the organization's comments together.

> "A reload fixes any comment refusal."

Split this by message. A reload can end a loading failure that affected one person and might not end one caused by a stored comment. It does not end the refusal for a comment that the page "no longer shows for your organization". For that message, forbid retries by anyone: the page sometimes accepts the save, which can delete the comment unseen.

> "Check the Activity Feed for refused attempts, then restore the old value."

Neither step applies. These refused saves produce no activity, and the attestation remains as it was.

> "Only Owners can clear attestations."

A member who can attest on the page can clear one, so address the warning about permanent comment deletion to all of those members.